**The `{ tool: ['Bash', 'Monitor'] }` matcher**

`{ tool: ['Bash', 'Monitor'] }` is the matcher a Claude Code mod passes as the second argument to `on('tool.call', ...)` when it blocks shell commands. A matcher is a filter object that limits which events a hook handles, and an array matches any value in it. Both tools belong in the list because Claude can run shell commands with either the Bash tool or the Monitor tool. If anyone runs the mod on Windows or with the PowerShell tool turned on, `'PowerShell'` goes in the array as well. Here `hook` is the mod's handler function:

```javascript
on('tool.call', { tool: ['Bash', 'Monitor'] }, hook)
```